**New redirect URI on a completely different domain, app already live. Consequences?**

The change starts a review. For a live Sign in with Claude OAuth app (beta), this applies when the new redirect URI isn't local (`localhost`, `127.0.0.1`, or `[::1]`) and isn't under the same proven domain as the homepage or a registered redirect URI. Both the new URI and the homepage must be on a proven domain, one verified by DNS TXT record. While the review runs, people can usually still sign in, but they see your homepage's hostname in place of the app's name and logo. If Anthropic declines the change or hasn't approved it after 14 days, only test users can sign in.